# Worked example: an IAM policy for real-time inference without batches on Claude Platform on AWS

Suppose a service should call Claude in real time but have no access to batch processing. Claude Platform on AWS controls access through AWS IAM, with actions written as `aws-external-anthropic:<Action>`. This policy does the job for a principal that authenticates with SigV4:

```json
{
  "Version": "2012-10-17",
  "Statement": [
    {
      "Effect": "Allow",
      "Action": [
        "aws-external-anthropic:CreateInference",
        "aws-external-anthropic:CountTokens",
        "aws-external-anthropic:GetModel",
        "aws-external-anthropic:ListModels",
        "aws-external-anthropic:GetWorkspace"
      ],
      "Resource": "arn:aws:aws-external-anthropic:*:*:workspace/*"
    },
    {
      "Effect": "Allow",
      "Action": ["aws-external-anthropic:ListWorkspaces", "sts:TagGetWebIdentityToken"],
      "Resource": "*"
    },
    {
      "Effect": "Allow",
      "Action": "sts:GetWebIdentityToken",
      "Resource": "*",
      "Condition": {
        "ForAnyValue:StringEquals": {
          "sts:IdentityTokenAudience": [
            "https://api.anthropic.com",
            "https://platform.claude.com"
          ]
        },
        "StringEquals": {
          "aws:CalledViaLast": "aws-external-anthropic.amazonaws.com"
        }
      }
    },
    {
      "Effect": "Deny",
      "Action": [
        "aws-external-anthropic:CreateBatchInference",
        "aws-external-anthropic:GetBatchInference",
        "aws-external-anthropic:ListBatchInferences"
      ],
      "Resource": "*"
    }
  ]
}
```

**Statement one** grants inference, token counting, model lookups and `GetWorkspace` on any workspace ARN.

**Statement two** uses `"*"` because `ListWorkspaces` is scoped to the whole account. A workspace ARN would have no effect on it. The statement also carries `sts:TagGetWebIdentityToken`, one of the two AWS STS actions that every caller needs.

**Statement three** grants the other STS action, `sts:GetWebIdentityToken`, under two conditions. The call must come through the Claude Platform on AWS gateway, and it must name one of Anthropic's two audiences. The managed policies `AnthropicFullAccess`, `AnthropicLimitedAccess` and `AnthropicReadOnlyAccess` limit the action in the same way.

**Statement four** blocks creating, reading and listing batches. There is no need for a separate entry for batch results: `GetBatchInference` governs the results route as well as the metadata route, so one denial closes both reads.